`/add-commerce-flow`, a command of the commerce-builder Claude Code plugin, sets wiring rules for the tools it adds. A tool keeps a permanent slot in the registry, whatever the request, as the commerce-prompt-caching skill explains. A write tool goes through the role's gates, and a presentation tool goes through enrichment; the commerce-trust-safety and commerce-ui-tools skills cover these. On the Python path, both the gates and the enrichment come with the executor imported from the anthropics/commerce-agents reference.